**Q: Half the rows in our per-person usage report say `server` and `cma` instead of a user. We fill it from headers that self-hosted Claude Managed Agents sends to our model gateway. Is that a bug?**

It's expected. Those rows come from sessions created with the server API key. In `inference.headers`, `{ from: creator_subject }` gives the single sign-on subject of the session's creator, and `{ from: creator_issuer }` gives the `issuer_url` of that creator's identity provider. For the server API key, they read `server` and `cma`.

Use these two sources only for metering at your own gateway, never for granting access. The server omits them from calls to an inference provider's own hostname. Because a subject can be an email address, have the gateway remove both headers before it forwards a call.